Marketers, PR specialists, agencies and analysts who need to draw insights from online conversations are the intended users of a social listening app in the Claude marketplace. According to its listing, the app helps them get from those conversations to actionable insights within seconds. The app is Brand24, which connects a user's Brand24 data to conversations in Claude.